**Oops, my release job ran twice and my custom Claude skill now has a duplicate version. How do I drop only the extra one?**

Call Delete Version in the Claude Platform Skills API:

```
DELETE /v1/skills/{id}/versions/{version}
```

Two values go in the path. Put the skill's ID, such as `skill_abc123`, in place of `{id}`, and the version you want removed in place of `{version}`. If you aren't sure which version is the duplicate, list the skill's versions first with `GET /v1/skills/{id}/versions`.

Check the URL before sending it. The shorter path `DELETE /v1/skills/{id}` is a separate operation, Delete Skill, and its target is the skill itself.